A newsroom has two headline generators that both run with the model's reasoning switched off. One sends `thinking={"type": "disabled"}` to Claude Sonnet 5, and the other sends `thinking={"type": "between_tools"}` to Claude Sonnet 5.5. Pointed at Claude Sonnet 5.6 through the Python SDK, both fail.

Any Messages API request that turns thinking off on Claude Sonnet 5.6 returns a 400 `invalid_request_error`. The first generator receives:

```text
"thinking.type.disabled" is not supported for this model. Use "thinking.type.adaptive" and to minimize thinking, set "output_config.effort" to "low".
```

The second gets the same message naming `"thinking.type.between_tools"`. One fix covers both: send `thinking={"type": "adaptive"}`, which lets the model decide when and how much to think, along with `output_config={"effort": "low"}`, which keeps that thinking to a minimum.